An operations lead is cataloguing what her team's Claude add-ons offer. She has covered basic contact lookup and now asks what else exists for tracking company events, getting suggestions and checking the account.

The Lusha plugin for Claude lists 24 tools, and 13 of them fall outside its core search and prospecting group. Six are signal tools, relating to Lusha's dated buying signals such as funding rounds and job changes: `signals_contacts_get`, `signals_contacts_search`, `signals_contact_filters`, `signals_companies_get`, `signals_companies_search` and `signals_company_filters`.

Four are recommendation tools: `recommendations_companies`, `recommendations_companies_filters`, `recommendations_contacts` and `recommendations_contacts_filters`. The last three stand alone: `website_visits_search`, `account_usage` and `purchase_options`.

She copies the names carefully, because the signal filter tools use the singular "contact" and "company", while the recommendation filter tools use the plural forms.